Before your agent tidies up old messages, ask three questions. Does the change add or alter the wait tool entry? Does it touch a result followed later by a response that contains a thinking block? Does it, after a compaction summary, remove or alter a call still running at that point, or the most recent result that call had before it? On the Claude API, a yes means the preserved-thinking prefix check can fail for a conversation using async tools, the slow calls acknowledged with `status: "running"`. These three are examples only, and each model determines what failure brings.